**Key fingerprints in MCP Registry signature errors**

Key fingerprints appear in the error that the official MCP Registry (in preview) returns when a signature does not match during `mcp-publisher login dns` or `mcp-publisher login http`. They identify the published keys that the Registry tried. A publisher compares them with the key that was meant to be published. The comparison helps reveal a stale record, or a private key that does not correspond to the published public key.